For a grant application, the developer of an exam-prep site for nursing students must add a footnote explaining where the cited Claude language scores come from. So far the draft says only "benchmark results."

The scores come from Global-MMLU, which extends the MMLU (Massive Multitask Language Understanding) test set to 42 languages. Anthropic's table reports it for Claude Fable 5.2, Claude Opus 5.6, Claude Sonnet 5.6 and Claude Haiku 5.5. An accurate footnote carries these conditions:

- The scores are zero-shot.
- All of them use adaptive thinking at the `max` effort level.
- Questions that safety classifiers blocked, or that went unanswered, are excluded, amounting to at most 1.7 percent of the questions for any one score.
- Each number is a percentage of the same model's English score.

How the models handle the site's own nursing questions is a matter for the developer's own tests.